An agent that reconciles invoices for a wholesale bakery runs long conversations on the Claude API, and each turn resends a growing pile of old tool results. Its developer has three money-saving ideas: trim early messages in her own code, shorten the instructions partway through, and move to a cheaper model.

All three interact with the preserved thinking check. Any cost lever that edits conversation history, `system` or `tools`, or that switches models, falls in this group. Anthropic's Preserved thinking page documents which models run the check and what a failed check does on each one, so she should read it for her current and candidate models before changing any code.

That page also governs which history edits are valid. The client-side pruning recipes in Anthropic's cost guide and cookbook do not account for the check, so she should not copy them without comparing them to it.